**Usage, cost and analytics reports: December 2026 additions in the Anthropic C# SDK**

The usage and cost reports gained chat and session tags in Anthropic C# SDK 13.21.0 (2026-12-14), which also put Claude Meetings in their product filter. Claude Science joined that filter in 13.23.0 (2026-12-18). Organization plugin analytics received plugin IDs in 13.22.0 (2026-12-16). Version 13.23.0 also added connector file upload and download counts to user analytics, and each user's tagged request count to the analytics users report.